Does prompting an agent for status updates mid-turn make it slower or more expensive? In Anthropic's multi-turn coding tests with Claude Fable 5.2, one method showed no noticeable increase in tokens or time while shrinking the longest silent stretch to about half its length. The method was a harness-appended reminder, sent after the latest tool results once several steps had passed with nothing for the user to read. It is delivered as a turn-scoped system message (`clear_at: "next_user_message"`, beta) on platforms that support mid-conversation system messages.